A program manager at a hotel group has already planned for systems integration, cost and data quality in her AI agent rollout. She wants to know which other problems she may have missed.

In the 2026 State of AI Agents Report, those three were the most cited challenges that organizations had encountered or anticipated in deploying AI agents, and four more followed. Security or compliance concerns were cited by 40% of respondents. Employee resistance or training needs drew 39%, and lack of internal expertise or skills drew 35%. Unclear ROI (return on investment) or business case was the least cited, at 20%. Security and employee resistance sat only a few points below the leaders, which ranged from 42% to 46%, so her checklist can reasonably give them similar attention.